A job board rewrites employers' rough notes into postings. Its response code dates from Claude Haiku 3 and has a short list of reasons a reply might end. Anything off the list falls into a default branch that publishes the text as finished.

Before this Messages API code moves to Claude Haiku 5.5, the list needs two additions. The `stop_reason` value says why a response ended, and code written for Claude Haiku 3 or Claude Haiku 3.5 should add handling for `refusal` and `model_context_window_exceeded`. In Python, with the value already read into a variable and the job board's own helper functions:

```python
if stop_reason == "refusal":
    hold_for_review(posting)
elif stop_reason == "model_context_window_exceeded":
    flag_as_unfinished(posting)
```

What each branch does is the developer's decision. With these branches in place, neither value reaches the default branch that publishes.